**Troubleshooting: missing or smaller numbers in Claude Code analytics**

The first three entries concern contribution metrics, the public beta part of Claude Code usage analytics that compares GitHub activity with and without Claude Code. It is for Team and Enterprise organizations on GitHub Cloud, and it isn't available to Console users or to organizations with zero data retention (ZDR) enabled for Claude Code.

**The dashboard says "GitHub app required. Install the GitHub app to view analytics."**
The Claude GitHub App hasn't been installed yet. Install it from github.com/apps/claude on the organization's GitHub account. Then, as an Owner or Primary Owner, go to Organization settings > Claude Code (claude.ai/admin-settings/claude-code), make sure that the Claude Code analytics feature is enabled, switch on GitHub analytics, and choose which GitHub organizations belong in the comparison.

**Setup finished an hour ago and the metrics are empty.**
Contribution metrics fill in automatically, but the first data can take as long as 24 hours. The dashboard currently processes data once daily.

**The app is authenticated, yet no data appears.**
Confirm two things: that the GitHub App is installed, and that the team has started using Claude Code.

**Usage totals dropped sharply on the first days of the month.**
Claude Code usage metrics cover the current calendar month and reset when a new month begins, so early totals are small. To follow trends over time, use the historical data visualization, which has daily granularity.